# Code review: a `*File` wildcard in a Claude Platform on AWS policy

Claude Platform on AWS authorizes each API route through an AWS IAM action with the `aws-external-anthropic` prefix. This statement was submitted to give a service access to the Files API and nothing else:

```json
{
  "Effect": "Allow",
  "Action": "aws-external-anthropic:*File",
  "Resource": "*"
}
```

**Problem 1: the pattern misses an action.** It matches `CreateFile`, `GetFile`, and `DeleteFile`. `ListFiles` ends in "files", so the service cannot list anything.

**Problem 2: the pattern grants unrelated actions.** IAM compares action names without regard to case, and "Profile" ends in "file". Four of the six user profile actions therefore match:

| Action | Route | Matched by `*File` |
| --- | --- | --- |
| `CreateUserProfile` | `POST /v1/user_profiles` | Yes |
| `GetUserProfile` | `GET /v1/user_profiles/{id}` | Yes |
| `UpdateUserProfile` | `POST /v1/user_profiles/{id}` | Yes |
| `DeleteUserProfile` | `DELETE /v1/user_profiles/{id}` | Yes |
| `ListUserProfiles` | `GET /v1/user_profiles` | No |
| `CreateUserProfileEnrollmentUrl` | `POST /v1/user_profiles/{id}/enrollment_url` | No |

The resource value makes the over-match effective. User profile actions are account-scoped, as `ListWorkspaces` is: a statement naming a workspace ARN does not grant them, but `Resource: "*"` does. As written, the service could create, read, modify, and delete user profiles.

**Requested change:** name the four Files API actions individually.

```json
{
  "Effect": "Allow",
  "Action": [
    "aws-external-anthropic:CreateFile",
    "aws-external-anthropic:GetFile",
    "aws-external-anthropic:ListFiles",
    "aws-external-anthropic:DeleteFile"
  ],
  "Resource": "*"
}
```

Use the same explicit list when the goal is to deny only Files API actions.